A design student wants to try, by hand, the same exercise that Claude is given before making a piece of art. He asks how the written part should begin and how long it should run.

The canvas-design skill in Anthropic's anthropics/skills repository gives a two-part recipe for generating a visual philosophy, which is an aesthetic movement written down so that it can later be expressed as artwork. The first part is to name the movement in 1-2 words. The skill's sample names are "Brutalist Joy", "Chromatic Silence" and "Metabolist Dreams". The second part is to articulate the philosophy in 4-6 paragraphs that are "concise but complete." The student would pick a title of no more than two words, then write between four and six paragraphs that capture the visual essence of the movement.